**The May 1, 2024 revision of Anthropic's Consumer Terms of Service**

Anthropic, the company that makes Claude, publishes a set of Consumer Terms of Service. The company revised those terms in 2024, and the changes took effect on May 1, 2024. A Claude Help Center notice titled "Consumer Terms of Service Updates" summarized the revision for users.

The subject of the revision was subscriptions. At a high level, the updated terms clarified two things for people who had purchased a subscription via an app: how they could pay for that subscription, and how they could manage it. The condition matters, because the clarification was described specifically for subscriptions bought through an app.

The subscriptions in question were subscriptions to Anthropic's consumer services. Claude Pro is one such subscription, and Anthropic named it as the example when it explained the update. A person who had bought Claude Pro via an app was therefore the kind of user whom the new wording addressed.

Anthropic also gave its reason for revisiting the terms. The company reviews its policies and terms, and its stated aim in doing so is to provide the highest level of protection and clarity for its users. The May 1, 2024 changes were presented in those terms, as added clarity about payment and subscription management.

The notice was only a high-level summary. Anthropic encouraged users to read the updated Consumer Terms of Service in full.